**How do I register one of my customers with the Claude API?**

*I run a product on top of Claude and want Anthropic's API to know which of my customers a request is for. Is there a call that registers a customer?*

Yes, the beta Create User Profile endpoint of the Claude API does this. Send `POST /v1/user_profiles` to register one of your platform's end customers. The response is a `BetaUserProfile` object whose `type` is always `user_profile`. Its `id` is the unique identifier for the profile and starts with the prefix `uprof_`. Keep that ID, because it is the value your platform sends on the requests it later makes for that customer. The body parameters, such as `access_type`, `name` and `metadata`, are all optional.